A developer working on a grocery delivery chatbot exported an Amazon Bedrock API key in her shell weeks ago for another experiment. Now her Terraform run for agents on Bedrock stops, even though her AWS credentials belong to the right account.

The leftover variable explains it. Claude Managed Agents doesn't accept an Amazon Bedrock API key, so the Anthropic Terraform provider stops when `platform = "bedrock"` is configured and `AWS_BEARER_TOKEN_BEDROCK` is set. She removes the variable and runs Terraform again:

```bash
unset AWS_BEARER_TOKEN_BEDROCK
terraform apply
```

Any pipeline job that exports the variable needs the same cleanup. For Claude Managed Agents on Amazon Bedrock, the provider signs requests with AWS credentials, taken from the default AWS credential provider chain or from the profile in `aws_profile`, and those credentials must belong to the account in `aws_account_id`.